`sandbox.network.tlsTerminate` is the Claude Code setting that `mask` entries in `sandbox.credentials.envVars` depend on. Masking gives sandboxed commands a placeholder value, and substitution of the real value runs only through the sandbox proxy, so set `tlsTerminate` alongside the mask. For test networks that use plain HTTP, `sandbox.credentials.allowPlaintextInject` is the alternative; it should stay off outside trusted test networks because the credential travels in cleartext.

```json
{
  "sandbox": {
    "network": {
      "tlsTerminate": {}
    }
  }
}
```